**What sits behind the chat window**

Open one of Anthropic's chat-framework quickstarts for Claude Managed Agents (beta), and everything on screen is the framework's work: it renders the conversation and displays incoming events. Those events originate on the server. Something there loops the agent, runs its tools in a sandbox, and retains the transcript of the conversation. In all three apps (Chat SDK, assistant-ui, and CopilotKit with AG-UI), that server-side component is a managed session, one running instance of the agent.